A data analyst on a trade show team is cataloguing what Claude can call once it is connected to the team's event platform. She has already noted the tools whose names end in `_load` and wants the rest of those that start with `get_`.

The RainFocus connector for Claude lists seven data dump tools, each with `DataDump` in its name:

```
get_entityDataDump_attendee
get_entityDataDump_exhibitor
get_entityDataDump_session
get_boothDataDump
get_scheduleDataDump
get_interestDataDump
get_exhibitorInterestDataDump
```

Five other `get_` tools neither end in `_load` nor belong to the data dump group:

```
get_attribute_search
get_meetingProgram
get_rooms
get_sessionAttendance
get_session_attendance
```

The last two look alike, but the connector's marketplace listing shows them as separate entries, so her catalogue needs both spellings. These twelve, added to the nine `_load` tools, make up the RainFocus connector's 21 `get_` tools.